How many days of buffer should go between pressing the launch button and emailing customers? The founder of a fleet maintenance log summarizer is asking because trucking firms will connect their own organizations and be billed for the Claude usage, and the announcement must not arrive before they can connect.

No buffer for review is needed if Anthropic invoices her organization for API usage and it buys no prepaid credits, which is invoiced billing. For a Linked billing app (Claude Platform OAuth, in beta) under that arrangement, publishing takes two clicks in the Claude Console: **Publish app**, and then **Publish app** again in the dialog box. Anthropic doesn't review the app, so it is live the moment it is published, and any eligible customer can link. Client authentication must already be set up. An app whose organization isn't on invoiced billing goes to Anthropic's review first.